# Postmortem: a product-catalog evaluation that broke when the Claude model changed

**Summary.** An evaluation script requested JSON from Claude through Anthropic's OpenAI SDK compatibility layer, which lets an OpenAI SDK call the Claude API. It used `response_format` as `json_schema` with `strict: true`, the only form the layer accepts (`json_object` and `text` return a 400 error). Switching `model` from `claude-sonnet-5-5` to `claude-sonnet-5-6` exposed two problems.

**Problem 1: 400 errors.** The schema carried a custom `x-order` keyword. Keywords outside JSON Schema are rejected in `response_format` except on Claude 5.5 and earlier models, which explains why the older model had accepted it. We removed `x-order`. We kept `nullable` on a string field, since the layer accepts that keyword on strings, numbers, booleans, arrays and enums. It returns a 400 error on objects, beside `anyOf`, `allOf` or `$ref`, and inside `allOf`.

**Problem 2: a retry loop.** Some replies ended with `finish_reason: "length"`, and the script resent them without limit. That value means the JSON can be cut short or absent; on models later than Claude 5.5 it can also mean the response does not match the schema. The handler now throws the output away and resends once with a larger `max_tokens` or `max_completion_tokens`. A second `"length"` ends the retries and prompts a check that prompt and schema request the same keys and values. In our case the prompt asked for a `color` key that the schema lacked.

**Rejected workaround.** Moving the schema into a function definition with `strict` would not have helped. The layer ignores `strict` for function calling, so tool use JSON has no schema guarantee. Schema enforcement there takes structured outputs in the native Claude API.